A birdwatching app already sends text questions to Claude, and its developer now wants members to attach a snapshot and ask what species might be on the feeder. The picture travels in the same Messages API request as the question. Claude vision takes it as a content block with `"type": "image"` and a `source` object, placed in the `content` list of a `user` message alongside `text` blocks. In Python:

```python
messages = [{
    "role": "user",
    "content": [
        {"type": "image", "source": {"type": "url", "url": photo_url}},
        {"type": "text", "text": "Which bird could this be?"},
    ],
}]
```

The `source` object has a `type` of its own with three possible values: `"base64"` for embedded data, `"url"` for a hosted picture, and `"file"` for a Files API upload. If the app runs on Amazon Bedrock or Claude Models on Google Cloud (Google managed), `"base64"` is the only value available.